A product manager on a Claude Team plan wants Claude to read her Linear tasks so she can stop pasting them in. Linear is a cloud service, so she needs a web connector, the kind of connector that links Claude to services hosted online.

On Team and Enterprise plans, an organization Owner must first add that connector for the organization. After that, she follows these steps:

1. Open the connector directory, or click **+ > Connectors** in any chat, and find Linear.
2. Click **Connect**.
3. Sign in with her existing credentials on the service's login page.
4. Review the permissions Claude is requesting and authorize access.
5. Return to Claude and test with a simple request like "Can you access my Linear?"

Claude can then search, read and in some cases take actions there, depending on the permissions she granted.